Some workloads that use the advisor tool on the Claude API don't need full-length responses from the advisor model. Limiting the advisor's output per call lowers both latency and output token cost for them. Since June 2, 2026, the limit can be placed directly on the advisor tool definition as `tools[].max_tokens`, the tool's own `max_tokens` parameter.